**Q: Our video render takes about 30 hours. Can a single MCP Task in Claude Managed Agents cover it?**

No. In Claude Managed Agents (beta), an MCP Task is an MCP call that can outlast the usual MCP tool time limit in a session with async tools, but such a call can stay open for at most 24 hours. At that limit, Anthropic's server closes the call with an error result, so your script would get an error in place of the render's output.

The MCP server gets no cancel request in this case. Your render might therefore still complete on the MCP server after the call has closed, so the error result isn't proof that the job stopped.